# Following one screenshot through a Claude computer use session

An agent built on the Claude API's `computer_toolset_20260801` toolset is testing a desktop app, and Claude calls the `screenshot` member. The image then passes through four stages.

**1. Capture.** Your application takes the picture, because computer use is a client-side tool. The image is stored in your environment, not by Anthropic. The same holds for the session's mouse actions, keyboard inputs and files.

**2. Transmission.** The application returns the image in a `tool_result`. Anthropic processes screenshot images and action requests in real time as part of the API call, and the API and data retention policy governs how long those requests are kept.

**3. Billing.** The screenshot counts as image input. An image produced by the `zoom` member is charged the same way, and the tool execution results you return consume tokens too. These amounts come on top of the tool definition overhead. If the agent also uses the bash or text editor tool, each brings its own token cost.

**4. Reading.** Claude now sees whatever was on screen, including text that someone else wrote. Instructions embedded in a webpage or image can act as prompt injection, meaning content that tries to redirect the model. Computer use is exposed to this and to jailbreaks like any frontier AI system, so apply the tool's security precautions.

Stage 1 explains why the tool is eligible for zero data retention (ZDR): your application decides where and how computer use data is stored. Restrictions apply to Covered Models, and eligibility does not remove stage 2, since the images and action requests in each call still reach Anthropic for processing.